**Search result blocks in the Claude API**

Retrieval-augmented generation (RAG) is the practice of finding relevant passages in your own data and giving them to a language model along with a question. The Claude API supports RAG with citations through the `search_result` content block. Your application performs the retrieval, wraps each piece of retrieved text in a `search_result` block, and sends it to Claude as part of the request.

A `search_result` block has two permitted locations. It can be part of a user message, or it can be nested inside a tool result, which is the content your application returns after running a tool that Claude called.

In the Anthropic Go SDK the block is described by `anthropic.SearchResultBlockParam`, which has four fields to fill in:

| Field | Holds | Example |
|---|---|---|
| `Source` | a string, such as a URL | `"https://docs.example.com/auth"` |
| `Title` | a string naming the result | `"Authentication"` |
| `Content` | the retrieved text | text blocks |
| `Citations` | the citation setting | a config value |

The response side is equally compact. Claude's answer arrives as content blocks, and the text blocks among them have the Go type `anthropic.TextBlock`. Any text cited from the search results is returned in the `Citations` field of each `TextBlock`, so a Go program reads the citations from the same block that holds the answer text.